**Create Enrollment URL (beta User Profiles API)**

Create Enrollment URL is the endpoint `POST /v1/user_profiles/{user_profile_id}/enrollment_url` in the beta User Profiles API. Calling it produces a link for the end customer of the user profile named in the path, and that link sends the customer to the Verification Portal from Claude Platform on AWS. The endpoint is not the right choice for the Claude API, where the link to create is an action URL.